`TryPickSucceeded` gives access to the message of a successful request in the Claude Message Batches API when using the Anthropic C# SDK. Called as `item.Result.TryPickSucceeded(out var ok)` on a result item, it fills `ok`, whose `Message.Content` holds the content blocks. Selecting each block's `Value` and filtering with `OfType<TextBlock>()`, both of which use `System.Linq`, leaves the text blocks, and each one's `Text` is the string to read.

```csharp
if (item.Result.TryPickSucceeded(out var ok))
{
    foreach (var text in ok.Message.Content.Select(b => b.Value).OfType<TextBlock>())
    {
        Console.WriteLine($"{item.CustomID}: {text.Text}");
    }
}
```